Mei's documentation agent hands some work to helpers: a subagent rewrites the API reference pages, and a skill reformats the changelog. After a bad run she restored the project's files. The changelog went back to its old text, but the reference pages stayed rewritten.

The difference comes from what file checkpointing in the Claude Agent SDK tracks. This feature backs up files before the Write, Edit, or NotebookEdit tools modify them, so that `rewindFiles()` (TypeScript) or `rewind_files()` (Python) can restore them. Edits made by subagents aren't tracked, which is why the reference pages kept their changes. Edits from a skill with `context: fork` are tracked when that skill runs in the foreground, which describes Mei's changelog skill.

When she plans which work must be reversible through a rewind, she counts foreground forked skills as covered and subagent edits as not covered.